Anjali maintains an MCP (Model Context Protocol) server for her company's reporting database. One tool needs a long description of its query syntax, and she had squeezed the text hard because everything past about two thousand characters was cut off in Claude Code.

The limit depends on how a description reaches the model. Claude Code 2.1.295 (October 8, 2026) changed MCP tool descriptions that the model loads through tool search, as opposed to those sent up front, to be cut at 16,384 characters instead of 2,048. Anjali can restore the full syntax guide for that route, as long as it stays within 16,384 characters, since longer text is still cut.

Descriptions sent up front have a separate limit. Version 2.1.296 (October 9, 2026) changed that default, and the one for MCP server instructions, from 2,048 to 4,096 characters.